**`send_query()` in the Claude Cookbook research agent module**

`send_query()` is the main entry point of `research_agent/agent.py`, a Python module built on the Claude Agent SDK in the Claude Cookbook recipe "The one-liner research agent" (published September 12, 2025). After one import, a single awaited call asks an independent research question. The module itself shows the agent's activity while it works, resets the context for a new conversation, and visualizes the final result.

```python
from research_agent.agent import send_query

result = await send_query("What is the Claude Code SDK? Only do one websearch and be concise")
```